When the question is how cell type neighborhoods differ in spatial data, a spatial neighbor graph has to exist before anything else runs. The scvi-tools skill in the Bio-Research plugin (anthropics/knowledge-work-plugins) creates it with squidpy's `sq.gr.spatial_neighbors(adata, coord_type="generic")`. A trained resolVI model (`scvi.external.RESOLVI`) then compares two groups from the `resolvi_celltype` column of predicted labels, for example `T_cell` and `Tumor`. The skill calls this step niche abundance analysis, and its method is `model.differential_niche_abundance`.

```python
import squidpy as sq

sq.gr.spatial_neighbors(adata, coord_type="generic")
niche_results = model.differential_niche_abundance(
    groupby="resolvi_celltype", group1="T_cell", group2="Tumor",
    neighbor_key="spatial_neighbors"
)
```